**Q: My understanding is that the TRES upload skill makes me vouch that my exchange key is read-only before it'll take it. True?**

True, and there is a second check as well. Before accepting exchange credentials, the `tres-wallets-upload` skill in the TRES Finance plugin for Claude Code has Claude ask two mandatory yes/no questions:

1. "Do you confirm the API key has **read-only permissions**? (yes/no)"
2. "Do you agree to the **Tres Finance Terms of Service**? (yes/no)"

Claude is told to proceed only once both are confirmed. These questions are part of step EX-3, the credential collection step. After the credentials and both confirmations are collected, the account moves on to the pending queue in step EX-4.